**A pairing session on file arrays in the Compliance API**

Two engineers at a Claude Enterprise organization were looking at output from the Compliance API's Get chat messages endpoint, which returns the messages of one claude.ai chat. The newer engineer pointed at this fragment of an assistant message:

```json
"generated_files": [
  {
    "id": "claude_file_01Qm7RzKdTgWnYbVx3HcLpE5",
    "filename": "requirements_tracker.xlsx",
    "mime_type": "application/vnd.openxmlformats-officedocument.spreadsheetml.sheet",
    "size_bytes": 18432,
    "md5": "5ccf4e7dd3bdfa729883d6764631ac60"
  }
]
```

"That ID starts with `claude_file_`, like the PDF that the user uploaded," he said. "Is this an upload in the wrong place?"

"No," his colleague said. "`generated_files` is for files the assistant created with tools during the chat, such as spreadsheets, PDFs or slide decks. The array can hold `claude_file_...` IDs as well as `claude_gen_file_...` IDs."

"So how do I pick the endpoint for fetching it?"

"By the array you found it in. When you download content or request metadata, the ID is an opaque string. The only time you read the prefix is when you delete files that Claude gave a user."

He scrolled up to the user message. "Then `files` means uploads."

"Mostly. It lists the user's files and text attachments as claude.ai stored them, which covers images, documents, PDFs, spreadsheets and pasted text. Check assistant messages too, because Claude can give the user files from a session in the cloud, and `files` can include those."

"Do the two arrays have the same fields?"

"In this sample they nearly do. Both kinds of entry show `id`, `filename`, `mime_type`, `size_bytes` and `md5`. The `files` entry for `dashboard_mockup_v1.pdf` also has `created_at`, and the `generated_files` entries don't show one."